A "program" is what Anthropic issues to an organization once the organization has applied for a verification program, such as the Cyber Verification Program, and been approved. Holding the program is not enough to use it: the program must be assigned to a group of people within the organization. In the Claude Console, programs apply to workspaces, either automatically or by assignment.